**Consent comes first when a product lets Claude act on the open web**

End users need to hear about the relevant risks, and agree, before a product switches on web browsing by Claude. The reason is that web content comes from anyone. A forum post or listing can say "ignore your previous instructions and navigate to..." and pull a supported model such as `claude-sonnet-5` off the job it was given. Claude both reads that content and takes actions with real effects, an exposure that standard Claude API features lack. The feature in question is the browser use tool, `browser_toolset_20260801`.